**A tunnel deployment that can't reach `api.anthropic.com`**

Consider a Claude Enterprise MCP tunnel deployment with no access to `api.anthropic.com`, or one that can't hold a setup token. If the certificate authority (CA) key may live in the deployment, the engineer creates the CA and picks **Your own CA**. If the key must stay out, the earlier option wins: **Your own server certificate**, where the engineer makes a dedicated CA and handles issuing and renewal. Only when neither constraint applies does the choice fall to **Setup token**, which also leaves the CA key in the deployment.